`trigger` and `keep` divide the work in `clear_tool_uses_20250919`, the strategy of Claude API context editing (beta header `context-management-2025-06-27`) that clears old tool results. `trigger` is the threshold: clearing starts once the prompt exceeds it, and its default is 100,000 input tokens. `keep` is the number of recent tool use/result pairs left afterward, 3 tool uses by default. Removal begins with the oldest tool interactions. This Python edit overrides both defaults:

```python
{
    "type": "clear_tool_uses_20250919",
    "trigger": {"type": "input_tokens", "value": 30000},
    "keep": {"type": "tool_uses", "value": 5},
}
```